**From tutorial to real use: two changes**

A session's event stream can end early, and an application built on Claude Managed Agents (beta, header `managed-agents-2026-04-01`) has to handle failures like that one. Adding such handling is one of two changes needed to bring the Python tutorial client for async tools, which messages an agent while a custom tool runs, into your application. The other is supplying real work for the tool. As written, the program merely waits 2 seconds and returns "Deployed to staging.", so your own code takes the place of that placeholder, the function `run_deploy`.